**Who runs the database query that Claude asks for?**

Your application does. If you give Claude a `database_query` tool in a Messages API request and the response contains a `tool_use` block for it, the query has not run yet. Use the block's `name` to find the matching implementation in your code base, call it with the block's `input` object, and keep the block's `id` so that the result can refer to this call. A fresh API request then carries the conversation forward. Tools handled this way, by the developer's own code, are called client tools.